# Four checks before you send the create request that restarts a compacted thread

A message thread on the Claude API is append-only, so threshold compaction (beta) can't rewrite its earlier turns. When the input reaches the trigger, the API returns a `compaction` block holding a summary, and you open a fresh thread from that block. Threads take the `compact_20260112` edit only with `pause_after_compaction` set to `true` and no `instructions`, on the Claude API, Claude Platform on AWS, and Claude in Microsoft Foundry. Send the beta headers `message-threads-2026-08-12` and `compact-2026-01-12`.

```json
{
  "model": "claude-opus-5-6",
  "max_tokens": 16000,
  "thread": { "type": "create" },
  "context_management": {
    "edits": [{ "type": "compact_20260112", "pause_after_compaction": true }]
  },
  "messages": [
    {
      "role": "assistant",
      "content": [
        { "type": "compaction", "content": "Summary: the user is planning a kitchen remodel..." }
      ]
    }
  ]
}
```

1. **The block has text.** A block with `content` of `null` is ignored without any error, which leaves the new thread with nothing from the conversation. The exception is a request that carries the `compact-2026-09-04` beta header, which gets a 400 error for such a block.
2. **The block comes first.** It belongs in an `assistant` message that no other message precedes. The request also must not finish on an `assistant` message holding anything other than the block. If either rule is broken, the API might answer without storing the request, and the following continue request fails with a 404 error.
3. **The edit is present.** Any request that includes a `compaction` block needs `compact_20260112` in `context_management`. Omitting it produces a 400 error.
4. **The model supports threshold compaction.** Claude Opus 5.6 does. Claude Opus 4.5, Claude Sonnet 4.5, and Claude Haiku 4.5 don't, and they return a 400 error for a request with the edit.